`percent`, `resets_at` and `scope` describe a single usage meter in a row of `SDKUsageReport.rate_limits.limits`, part of the TypeScript Agent SDK's experimental `/usage` report type (exported in v0.3.273 and later).

```typescript
percent: number;
resets_at: string | null;
scope?: {
  model?: { display_name: string } | null;
  surface?: { display_name: string } | null;
} | null;
```

`percent` is the share of the window used, from 0 to 100. `resets_at` is an ISO 8601 timestamp for when the window resets, and it can be `null`. The optional `scope` tells what a scoped row is for, a model or a surface, and supplies the server's label in `display_name`.